Nicole Judson, Influencer Marketing Manager at Miro, first tried Claude Cowork after seeing a LinkedIn post. The post came from a creator marketing leader who was using Cowork to take a first pass on influencer scripts against a brief. Judson, who was managing nearly 90 influencers across three Miro events, told Anthropic that the idea "clicked immediately."